**The last step in connecting an MCP server to Claude for Desktop**

Restarting Claude for Desktop finishes the setup of a new Model Context Protocol (MCP) server, and the restart comes after the edited configuration has been saved. For someone testing the Ruby weather server, the order is to add the server's entry, save the change and then restart the app. The file being saved is `claude_desktop_config.json`.